Bedrock-runtime, listed as Amazon Bedrock (bedrock-runtime), makes keep-tail compaction available as a beta via the InvokeModel API. The feature condenses older conversation turns into a summary block, after which the application resends recent turns verbatim. On this platform the beta `compact-2026-09-04` travels in the request body. Coverage equals the Claude API's 18-model list for the feature with two entries absent, Claude Mythos 5 and Claude Mythos Preview, leaving 16 models.